`ant auth login` leaves you with credentials that both the Anthropic SDK and the `ant` CLI use automatically, unless the `ANTHROPIC_API_KEY` environment variable is set. With that variable unset, Python SDK code for the Claude API, including Claude Managed Agents (beta), can create a client with no key passed in:

```python
from anthropic import Anthropic

client = Anthropic()
```